A backend engineer at a logistics firm tests her Claude prompts one case at a time, and the wait is long. She wants several cases running at once, but worries about being throttled for sending too many requests.

The Python `PromptEvaluator` class in Claude Academy's "Claude with Amazon Bedrock" course covers this. It wraps the course's evaluation pipeline, handling dataset generation (creating test cases) and model grading (having a model score the outputs). It supports concurrency to speed up evaluation, set through `max_concurrent_tasks`:

```python
evaluator = PromptEvaluator(max_concurrent_tasks=5)
```

The course's advice is to begin with a low concurrency value, like 3, to avoid rate limit errors, and to adjust it based on API quota. She therefore starts here and changes the number according to what her quota allows:

```python
evaluator = PromptEvaluator(max_concurrent_tasks=3)
```